The launch-review skill in Anthropic's product-legal plugin (claude-for-legal repository) has a placement rule for sector hints, its prompts to surface sector-specific legal regimes. If a hint fires and no dedicated category in the base framework covers it, Claude is to insert it as its own category, for example "6a. Sector overlay — children / COPPA + CA AADC". It should not disappear into category 6, Regulatory, as an afterthought. The skill's reason is that the sector regime often supplies the controlling floor.